**Getting a 400 when updating a federation rule in the Claude API. The JSON is valid. What should I check?**

Look at two things first. One is references: every service account and workspace named in the request must exist in your organization, and the Update Federation Rule endpoint (`POST /v1/organizations/federation_rules/{federation_rule_id}`) rejects invalid ones with a 400. A mistyped service account ID in `target` or a wrong `workspace_id` would trigger it.

The other is the rule's state. An archived federation rule cannot be updated at all, and trying to do so also returns 400. The way forward for an archived rule is to create a new rule instead. Individual parameters have their own 400 cases too, such as any non-empty `attributes` value, which isn't supported yet.